**I assume the Common Room plugin expects Claude to look up who I am before it starts prospecting. Is that right?**

Yes. The partner-built Common Room plugin, found in Anthropic's knowledge-work-plugins repository, includes a `Me` context guide, and it tells Claude to always fetch the `Me` object first in these cases. `Me` is Common Room's object for the currently authenticated user. The exact instruction reads: "Always fetch `Me` before running account research, prospecting, or any workflow that should be scoped to the user's territory." The rule therefore covers prospecting by name, account research by name, and any other workflow where the results should be limited to your territory.